**Q: This customer has three workspaces linked to their user profile, and only one was ever busy. Is archiving that one enough to delete the profile?**

It isn't. The Claude Platform API refuses to delete a user profile until every workspace linked to it is archived, so all three have to go, each following the steps for an attached user profile.

Archiving can't be undone, so prepare each workspace first. For an Enterprise Frontier Safeguards (EFS) customer, stop the requests that carry the user profile ID and wait for open Safety Cases to close. Download the files and results you need and delete those you must erase, because neither is possible afterward. If a bucket was attached, the API also refuses the delete until 3 hours have passed.